AdvisorWorld Reference Data is a plugin listed in the Claude marketplace, at claude.com/marketplace/plugins/advisorworld-reference-data. It is for looking up and comparing sourced tax reference data for U.S. states, and it covers three kinds of tax: income, estate, and inheritance. The data comes with field-level citations and with verification receipts. The listing's one-line description reads "Compare sourced U.S. state tax reference data."